**The Inference hooks `attachment` block**

An `attachment` block describes a file attached to a conversation that Inference hooks (Claude Enterprise only) send to an AI security server for a verdict. `file_name` is the original file name or path, `media_type` is the media type, and `size_bytes` is the original file's size. `text` holds text content when available, such as extracted document text, an audio transcript, or link metadata. A prompt frame, the request sent before inference starts, never holds raw attachment bytes.

```json
{
  "type": "attachment",
  "file_name": "q2-report.txt",
  "media_type": "text/plain",
  "size_bytes": null,
  "text": "Q2 revenue grew 14% quarter over quarter..."
}
```